Revoke first, archive second: that order applies to a Claude Enterprise MCP tunnel because archiving does not revoke tokens. Every token listed under **Connect tokens** and **Setup tokens** has a three-dot menu, and an Owner or Primary Owner chooses **Revoke** in each. These lists are on the tunnel's page, opened from **Organization settings > Tunnels** in claude.ai. The last click, which permanently disconnects the tunnel's clusters and hosts, is **Archive** in the page's top three-dot menu.